Copying a build file from an old project left Dmitri's new vineyard-tour booking prototype aimed at a years-old Java release. He wants its settings to match the starter setup for calling Claude through the Anthropic Java SDK. The Claude API Java quickstart asks for JDK 25 or later, and both of its build files target Java 25.

Gradle states the target through a toolchain block in `build.gradle.kts`:

```kotlin
java {
    toolchain {
        languageVersion = JavaLanguageVersion.of(25)
    }
}
```

Maven states it as a property in `pom.xml`, where `maven.compiler.release` is 25. That same properties block sets `project.build.sourceEncoding` to `UTF-8`:

```xml
<properties>
  <maven.compiler.release>25</maven.compiler.release>
  <project.build.sourceEncoding>UTF-8</project.build.sourceEncoding>
</properties>
```

Dmitri replaces the inherited version setting with whichever snippet matches his build tool, and confirms that the JDK on his machine is 25 or newer.